A wedding invitation site builder running on Claude Opus 4.6 kept producing pages set in Inter. The developer banned that one font, and Space Grotesk began appearing instead.

Anthropic's sample `<frontend_aesthetics>` system prompt snippet, written to encourage better frontend design, addresses both problems. Its typography line reads:

```text
- Typography: Choose fonts that are beautiful, unique, and interesting. Avoid generic
fonts like Arial and Inter; opt instead for distinctive choices that elevate the
frontend's aesthetics.
```

The snippet also lists Inter, Roboto, Arial and system fonts as overused families. Its final lines cover the second symptom:

```text
Vary between light and dark themes, different fonts, different aesthetics. You
still tend to converge on common choices (Space Grotesk, for example) across
generations. Avoid this: it is critical that you think outside the box!
```

The developer replaces the single-font ban with the full snippet, which asks for variety across generations.